Anyone on a paid plan who wants Claude to work inside their browser, for instance to move between Google Calendar and Salesforce and draft call logs, already has access to the product that does it. Setup consists of installing a Chrome extension and logging into the sites that the task involves. That extension is Claude in Chrome, and its availability covers all paid plan users.